From a café, Arjun opens claude.ai and starts a Claude Code session that runs on his desktop at home. On that desktop, auto mode is his default. He doesn't choose a mode when starting the session and wants to know which one it will use.

The home computer serves the session with `claude remote-control`. Claude Code 2.1.361 (January 6, 2027) changed sessions that are started on claude.ai and run on the user's own computer this way to use auto mode under two conditions: auto mode is that computer's default, and the user picks no mode.

Arjun meets both conditions, so his session uses auto mode. If he picks a mode himself when starting the session, or if the desktop's default is something else, this change doesn't apply.